Authorization code flow with PKCE is the OAuth name for how Linked billing ties a customer's Claude organization to a developer's OAuth app. In Claude Platform OAuth (beta), the product's back end sends the user to the approval page on `auth.claude.com`, the user approves the app, the browser returns with a one-time code, and the back end exchanges that code for the connection's ID and OAuth tokens.